`ChatListResponse` is an object type in the chats part of Anthropic's Compliance API. It holds chat metadata for listing chats, and the messages of a chat are not part of it. The API reference describes the object as "Chat metadata for listing chats (without messages)." Chats are listed through this request:

```http
GET /v1/compliance/apps/chats
```